The platform administrator at a media company gets a request from the editorial tools team: they want to add article summaries to their internal publishing app. Her teams have run everything on AWS for years, and she'd rather not ask them to learn an unfamiliar stack just to ship one AI feature.

Amazon Bedrock suits this situation because developers can securely integrate and deploy generative AI capabilities into their applications using the AWS services they are already familiar with. The service is fully managed and gives access to foundation models from leading AI companies, Anthropic's Claude models among them, through a single API. Her team can add Claude-powered summaries to the publishing app with the AWS services they already know. Because Amazon Bedrock is serverless, it also brings no infrastructure for her to manage.